**Ordering events in a request that answers a paused agent**

Tool result first, system context second, both in the same request. That ordering applies when a Claude Managed Agents (beta) session has gone idle with tool events pending and the application wants to add a `system.message` on a model that supports it. One exception exists: if the session has async tools, meaning tools the agent invokes from its own scripts, the sequence `user.message` then `system.message` can be accepted. The idle state in question carries the stop reason `requires_action`.